**Does switching self-hosted Claude Managed Agents from `runc` to gVisor migrate the old sessions automatically?**

No. Sessions from before the move keep running under `runc`, the standard container runtime, and the same is true if you move to Kata. Under `runc`, agents' commands share the node's kernel, where a flaw can give an agent control of the node and every pod on it. To end those earlier sessions, archive them, but mind the order. Archiving a session deletes its `/workspace` volume, so first copy out any files that you need, and archive only after that.